A `try`/`finally` pair gives a TypeScript browser agent its shape on Anthropic's beta browser toolset. The `try` part builds the tool runner and reads its messages asynchronously. The `finally` part releases the driver, the provider's object that operates the browser, by calling `await browser.close()`, which the runner never does itself. The driver class here is fictional, so use a real provider's.

```typescript
import Anthropic from "@anthropic-ai/sdk";
import { ExampleBrowser } from "example-browser-provider"; // made-up provider

const client = new Anthropic();
const browser = new ExampleBrowser();
try {
  const runner = client.beta.messages.toolRunner({
    model: "claude-opus-5-6",
    max_tokens: 1024,
    tools: [browser],
    messages: [{ role: "user", content: "Describe the page at example.com." }]
  });
  for await (const message of runner) {
    console.log(message);
  }
} finally {
  await browser.close();
}
```